A model-and-effort ladder is a cost-tuning procedure for agents on the Claude API. It runs each combination of model and `effort` (the setting that scales how many thinking and tool-use tokens a model spends) against one fixed eval. The ladder in the Claude Cookbook cost optimization guide (August 9, 2026) stepped through Opus at high, medium and low effort, then Sonnet at high, medium and low, then Haiku 4.5, which takes no effort parameter. Every rung records pass rate, request count and cost per task, and the winner is the cheapest configuration that still clears the quality bar.